**How to repair a DCF case selector that does not switch scenarios**

In a discounted cash flow (DCF) spreadsheet with several scenarios, a case selector cell chooses the scenario and a consolidation column is supposed to update when the choice changes. The troubleshooting guide of the dcf-model skill, in the model-builder plugin of Anthropic's anthropics/financial-services repository, lists these steps for a consolidation column that is not updating.

1. Look at the case selector cell and confirm that it holds 1, 2, or 3.
2. Inspect the INDEX/OFFSET formulas. They need to reference the correct row range and the correct selector cell.
3. Make sure the selector is addressed with an absolute reference. The guide's example is `$B$6`.
4. Test the result by changing the selector cell by hand and verifying that the projection values update.

Wrong row references also turn up elsewhere in the same guide, as the usual cause of #REF! errors. Its explanation is that formulas end up referencing the wrong rows after headers have been inserted. For that error it advises rebuilding with correct row references, or starting over following layout planning. To keep the problem from arising, it says: "Define all row positions BEFORE writing formulas".

The two symptoms look different on the sheet. A #REF! error shows as an error value in a cell, whereas the selector fault shows as a consolidation column that stays the same when the scenario is switched. The manual test in step 4 is the guide's way of checking for the second one.